A platform engineer lets Claude Code work in auto mode on a repository holding hours of uncommitted edits and her infrastructure definitions. She worries that a cleanup step could wipe those edits or tear down a stack.

Claude Code 2.1.183 (June 19, 2026) tightened auto mode safety against these cases:

- `git reset --hard`, `git checkout -- .`, `git clean -fd` and `git stash drop` became blocked when she hadn't asked to discard local work.
- `git commit --amend` became blocked when the commit wasn't made by the agent in the current session.
- `terraform destroy`, `pulumi destroy` and `cdk destroy` became blocked unless she asked for the specific stack.

The blocks depend on her request. If she does want local changes discarded, she says so. If she wants a stack destroyed, she names that stack.